Some conversations can't be stored by the API, so a naive loop would fail to continue, rebuild the thread, and fail again on every turn. The sign is a `thread_not_found` error on the continue request that immediately follows a replay of the full history. Code that manages message threads (Messages API beta `message-threads-2026-08-12`) by hand detects this by remembering where the last reply came from, for example in a boolean named `replayed`, and then sends the conversation without `thread` from that point.